**We repeat the same reserve review every quarter for several lines of business. Do I have to rebuild the prompt for Claude each time?**

No. Ask Claude to save the review as a skill. A quarterly reserve review is the same loop each cycle, and once it is saved as a skill, next quarter's review follows the same steps across all your lines.

Claude Academy's reserve review use case suggests the timing: get the review working for one segment first, then save it. In its example, that segment is Personal Auto BI, and the steps are reading the workbook and validating formulas, pulling the prior filing and new bulletins, flagging development factors and tail assumptions, and producing a brief to take into Claude for Excel.